**Getting the events a thread emitted before you connected**

Past activity can't be recovered from a session thread's stream in Claude Managed Agents (beta), because streams don't replay. When you arrive late and need the whole record of what one agent's thread has emitted, list the events instead. The Python SDK method for this is `client.beta.sessions.threads.events.list`, which needs the thread's ID and the session's ID. Each returned event exposes fields such as `type` and `processed_at`.

```python
history = client.beta.sessions.threads.events.list(thread.id, session_id=session.id)
for event in history:
    print(event.type, event.processed_at)
```